Checking arguments before any processing falls to the server when prompt templates are exchanged over the Model Context Protocol (MCP). Coping with a large prompt list through pagination falls to the client. Respecting capability negotiation is shared by the two parties. Version 2026-07-28 of the specification states each of these duties as a SHOULD and groups them as the implementation considerations for prompts.